**I wanted to log the opening prompt from the object that `sessions.create` hands back in Python. Surely Claude Managed Agents returns what I sent?**

It doesn't. In Claude Managed Agents (beta), the `initial_events` you seed a session with are not echoed on the create response. They are stored on the session, so read them from its event list. With `seeded_session` as the result of the create call:

```python
for event in client.beta.sessions.events.list(seeded_session.id):
    if event.type == "user.message":
        for block in event.content:
            if block.type == "text":
                print(f"Seeded event: {block.text}")
```

The loop picks out `user.message` events, walks the blocks in each one's `content`, and prints `block.text` for the `text` blocks. Seeded events are persisted before the create response returns, so you can run this right away.